`/business-report`, a command in the SearchAtlas Toolkit plugin on the Claude marketplace, performs a deep dive on a single business. It pulls OTTO project data, brand vault, Site Explorer, Google Business Profile (GBP), PPC (pay-per-click) and LLM visibility from SearchAtlas. After gathering that material, it presents a structured report with actionable recommendations.